**Q: Enterprise admin here. We already pull Claude for Microsoft 365 sessions programmatically. Do Google Docs, Sheets, and Slides sessions need different endpoints or keys, and what about our own encryption key?**

You can use what you have. On Enterprise plans, sessions from Claude for Google Workspace (in beta) are available through the Compliance API, returned through the same endpoints and Compliance Access Keys as Claude for Microsoft 365. The sessions include prompts, responses, tool calls, and the edits Claude made.

Customer-managed encryption keys (CMEK) are supported for Enterprise as well. The conversation data that Anthropic stores is encrypted under the customer's key, and the extension needs no extra configuration for this.